**Briefing for clinical faculty: what the supervisor review queue tells you**

*Subject.* The supervisor-review-queue skill in the Claude for Law School Clinics plugin (`legal-clinic`), from Anthropic's claude-for-legal repository. In clinics that chose the formal review queue, student work waits there for the professor's approval.

*Workload at a glance.* The "What's waiting" view reports how many items are pending and how many hours the oldest has waited. Deadline-sensitive items and standard items appear in separate tables listing ID, type, client, student, why flagged and waiting. Opening one item brings up its full content, why it was flagged and the student's notes.

*Students who may need attention.* The same view includes a by-student breakdown, meant for spotting who is queueing a lot and who might need a check-in.

*Patterns worth acting on.* In the skill's words, "The queue is also data." A pattern in returned items, such as "Student X keeps missing the service requirement", is a coaching conversation. A pattern in the professor's edits, such as "Everyone's demand letters are too long", is a `/ramp` update for next semester.

*Evidence of review.* All actions are logged. Approval logs count as clinic records showing that a licensed attorney, solicitor, barrister or other authorised legal professional in the clinic's jurisdiction reviewed student work before it reached a client or court. The skill says this matters for the clinic's own compliance and for student evaluation.

*Limits.* The skill does not auto-approve; approval belongs to the professor. The queue is a gate for work product and leaves the clinic's existing supervision structure in place, so it does not stand in for case rounds, one-on-ones or watching students in action.